List cost can keep growing in a Claude Managed Agents session with async tools even after its budget is used up. The reason lies in the rules at the session budget cap: open scripts and their open calls are permitted to carry on, and their cost counts until they finish. A developer who allows a pending call at that point should expect it to execute despite the cap. These rules belong to the Managed Agents beta (header `managed-agents-2026-04-01`).